**What does the Kahoot! plugin in the Claude marketplace actually do?**

The Kahoot! plugin is listed in the Claude marketplace under the tagline "Create kahoots instantly". Its listing says that the plugin transforms any topic, document, or link into a live, interactive learning session, and that it does so in seconds. A kahoot, as the listing presents it, is a ready-to-play multiple-choice activity. The speed and the range of inputs are the listing's own claims about the plugin.